**Q: When did Claude Tag come out, and which customers can use it?**

Anthropic announced on June 23, 2026 that Claude Tag was available in beta. The beta was offered to two account types, Team and Enterprise. Anthropic described Claude Tag as "a new way for teams to work with Claude, starting in Slack," so Slack is the first place where the product runs. In practice, people at a Team or Enterprise customer can tag @Claude in Slack channels and delegate work to it. The June 23, 2026 release was labeled a beta, and Team and Enterprise were the only account types that the announcement named.